A consultant has a presentation due that needs both market research and data analysis, and she cannot do the two at once. She asks how one person might direct several AI agents.

Rakuten's Yusuke Kaji, speaking to Anthropic about Claude Managed Agents, said his colleagues managed teams of agents the way a strong leader guides a team. He described one colleague's regular routine. The colleague spawned multiple agents in parallel, giving market research to one and data analysis to another. While those ran, the colleague reviewed outputs that long-running agents had generated overnight and shared concrete feedback in real time. The colleague then coordinated all of the results into a final deck. Kaji presented this as a display of leadership skills.